**Q: I've bought parts for years, and a little competitive pressure moves late bidders. Can I get Claude for Manufacturing to tell a supplier where a competitor landed?**

The supplier-quote-request skill won't include that. A chase, its follow-up draft to a late supplier, says nothing about other bids, not even that they exist: no other supplier's name, no price, no count of bids, no "you are the last to respond", "we will decide with the bids we have" or "this is competitive". The deadline and the package are its only pressure, and the outbound check for leaked names and prices runs on every chase block. If you ask, you get the draft without it and one sentence why: a competitor's price in a chase is "the incumbent's-price leak in another envelope".